64k tokens became the default maximum output for Claude Opus 4.6 in Claude Code, and 128k tokens became the upper bound for the Opus 4.6 and Sonnet 4.6 models. Both figures were increases over the earlier limits, and both came in a single release of Anthropic's terminal coding tool, version 2.1.77.